**I'm writing a small wrapper that builds the tool entry for Claude's browser use tool. Which keys should it allow, and how are per-action settings shaped?**

Allow `type`, set to `browser_toolset_20260801`, plus three more fields: `configs`, `cache_control`, and `allowed_callers`. The entry goes in the `tools` array of a Messages API request and has no `name`.

Per-action settings live in `configs`. It's an object, not a list, and its keys are the names of the toolset's members, meaning the individual tools such as `navigate` or `file_upload`. Each member's value accepts two fields: `enabled` and `defer_loading`.

```json
{
  "type": "browser_toolset_20260801",
  "configs": {
    "file_upload": { "enabled": true }
  }
}
```

`enabled` decides whether Claude is offered the member, and `defer_loading` decides whether the toolset's definition is deferred for tool search.